**What does the frontend-design skill say about page layout and backgrounds?**

Both should avoid the default. In the frontend-design skill that Anthropic's November 19, 2025 article on creating Skills uses as an example, spatial composition means unexpected layouts: asymmetry, overlap, diagonal flow and grid-breaking elements, with either generous negative space or controlled density. For backgrounds, Claude is asked to create atmosphere and depth rather than falling back on solid colors, using effects that match the overall aesthetic. The skill names gradient meshes, noise textures, geometric patterns, layered transparencies, dramatic shadows, decorative borders, custom cursors and grain overlays.